**Q: Our team wants to commit one `.mcp.json` for Claude Code, but everyone has different local paths and their own API keys. Do we each need a separate file?**

No, one shared file works. Claude Code expands environment variables in `.mcp.json`, the project-root file that holds project-scoped MCP (Model Context Protocol) server definitions. Commit the file with references such as `${API_KEY}` in place of real values, and each person sets those variables on their own machine.

References are allowed in five values of a server entry: `command`, `args`, `env`, `url`, and `headers`. One exception applies to remote servers: in `url` and `headers`, certain credential names, such as `ANTHROPIC_API_KEY`, read as empty, so use a variable name of your own there.